**Previews in Claude Managed Agents are just temporary text, so I assumed that using event deltas is covered by ZDR. Is that right?**

No. Claude Managed Agents (beta), including event deltas, the feature that previews response text during generation, is not eligible for zero data retention (ZDR). There is one exception: self-hosted Managed Agents under Legacy ZDR.

A session, the resource whose event stream you are reading, is stateful. Its transcript persists until you delete it. The temporary character of a preview on your screen doesn't change that, so if you want a transcript removed, you need to delete it yourself.